**I only signed up for an Anthropic research survey, so surely that data can't be used for marketing to me?**

It can be. The Supplemental Anthropic Interviewer Privacy Policy lists service updates, communications, and promotion of Anthropic's Services that may interest you as a purpose for processing Study Participation Data, which is the responses, associated account data, and metadata collected from participants in Anthropic research studies, surveys, or interviews. Three legal bases support this purpose. Contract applies where processing is necessary to perform a contract with you. Consent applies where it is requested for a specific communication. Legitimate interests also apply, and Anthropic describes that interest as promoting its Services and sending direct marketing that may be of interest to you.